**Can Anthropic push a notice to my server when something breaks at the organization level, or do I have to keep polling?**

It can push. Claude Platform has organization webhooks, a beta feature on the Claude API. You register an organization webhook endpoint, which is a URL where Anthropic sends events about your organization. An encryption key that stops working is one example of such an event.

Endpoints are managed through the Admin API, under this path:

```
/v1/organizations/webhooks
```

The Claude Console is a second place to manage them, but only for some event types, so don't assume the Console covers every type you want. Your organization also needs organization webhooks turned on. Without that, requests return a `404`.